**Timeline: the life of one answer under `/customer-research`**

This timeline follows a routine question through the `/customer-research` skill in Anthropic's customer-support plugin, from finished research to long-term upkeep.

**When the findings are compiled.** Claude is instructed always to assign and communicate a confidence level. The four choices are High, Medium, Low and Unable to Determine.

**Before the reply.** The skill supports answering directly when official documentation clearly addresses the question, when multiple reliable sources corroborate the answer, when the question is factual and non-sensitive, when the answer involves no commitments, timelines or pricing, or when similar questions were answered before with confirmed accuracy.

**After the research is complete.** The workflow closes with a step called Knowledge Capture. Claude offers to save the findings to the knowledge base, to create a FAQ entry, or to draft a runbook entry. The aim is to build institutional knowledge and cut duplicate research across the team.

**At the decision to document.** An entry is worthwhile if the question is a repeat or is likely to recur, if compiling the research took significant effort, or if several sources had to be synthesized. The same holds when the answer corrects a common misunderstanding or carries nuance that is easy to get wrong.

**As the entry is written.** Every entry is date-stamped. It is flagged if it references specific product versions or features, and it is tagged for searchability by topic, product area and customer segment.

**Each quarter.** Entries are reviewed and updated.

**Once the entry is no longer relevant.** It is archived.